The web search fix reported on November 23, 2026 corrected an undercount in the Claude Enterprise Analytics API. In List User Activity, the top-level `web_search_count` had not counted every search tool that Claude uses in chats. It now includes the omitted searches, most of which come from Chat and Cowork unified, so it can be higher. Data for November 17, 2026 (UTC) and later is affected, including days already pulled. Earlier days were not recounted.